# Looking up one role by its identifier

Tomás, a support engineer at a publishing house, receives a ticket that mentions one role identifier and asks what it refers to. He has no use for the whole set of roles and wants only that one.

Get Compliance Role, an endpoint of the Claude Compliance API, retrieves a single role. The method is GET, and the path holds two placeholders:

```
GET /v1/compliance/organizations/{org_uuid}/roles/{role_id}
```

Tomás fills `org_uuid` with the identifier of the organization and `role_id` with the identifier from the ticket. He needs both values, because the role sits under its organization in the path. This address is the List Compliance Roles path, `/v1/compliance/organizations/{org_uuid}/roles`, with `/{role_id}` added at the end. That final segment narrows the request from the organization's list of roles to one role.